**Our HR tool should trigger Claude Enterprise invitations. Do we send the email ourselves, and can we give people a longer deadline to accept?**

The platform handles both. Your tool calls `POST /v1/organizations/invites` on the Admin API with the person's `email` and a `role`. That call sends the invitation email and returns the invite object. The `expires_at` value in it is assigned by the server, so read it from the response instead of choosing one.

Two limits affect the design. First, `role` accepts only `user` or `managed`. Second, if your identity provider provisions users automatically through JIT or SCIM, your organization cannot create invites through the API at all. The key needs `write:members`, plus `write:rbac_groups` for the `managed` role or a non-empty `rbac_group_ids`.